A public library's IT volunteer has built an MCP server, a service that exposes tools for Claude to call, on top of the room-booking system. It runs on a machine in the back office that is reachable only from the library's internal network. Giving it a public address seems to be the only way to let a Claude-based assistant check which study rooms are free.

MCP tunnels was built for this arrangement. It became available on Claude Platform on May 19, 2026, for connecting to MCP servers in a private network. The booking server is such a server, so the volunteer can connect to it through MCP tunnels while it stays on the internal network. The feature was released as a research preview, a status the volunteer should weigh before patrons come to depend on the assistant.